**Q: My understanding is that during discovery, `/claim-chart` turns the weak rows of a civil chart into a discovery to-do list. Right?**

That is correct. Each element in a civil chart built with the `/claim-chart` skill, part of the Litigation Counsel plugin in Anthropic's claude-for-legal repository, carries a state: `supported`, `partial`, `disputed`, `gap` or `needs-discovery`. When the case is in the discovery phase, the skill has Claude take every element marked `gap` or `needs-discovery` and ask what discovery is needed for it. Four things are to be identified: which witnesses, which document custodians, which interrogatories, and which requests for admission (RFAs). If causation has no evidence yet, for example, the framing asks whose testimony and whose files bear on it.